# Design Note: Two-Step Ticket Workflow on the Messages API

**Summary.** Support replies move from a single Messages API request to a workflow on Claude Platform. In a workflow, our code sends several requests to Claude in an order fixed ahead of time.

**Steps**

| Step | Request to Claude | What our code does next |
|---|---|---|
| 1 | Sort the ticket into refund, technical question, or general question | Check the answer and pick the matching prompt and help articles |
| 2 | Write the reply using that kind's prompt and articles | Take the reply as the result |

**Isolation.** Every kind of ticket has a prompt of its own. A change to the refund prompt leaves technical replies untouched.

**Visibility.** Because each step is a separate request, we can log its output, grade it, and check it before the following step runs. After step 1, our code confirms that the answer is one of the three kinds. Any other answer goes to a person.

**Cost to customers.** Step 2 cannot begin until step 1 finishes, so customers wait longer than they did with one request. We accept the wait only to get more accurate replies, and a test must show that we get them.

**How we test.** That test is an eval: real inputs plus a way to grade what comes back. It is the same kind of test that tells a team when to move up from a simpler build. For the single request, it meant running last month's real tickets, grading each reply against our written definition of a good one, then reading the misses to see which kinds of tickets they answered. The workflow is graded against that same definition.